**I installed a command-line helper just for my own use, and it's prompting for a Claude API key. What should I pick in the Console form?**

Set **Linked account** to yourself when you create the key in the Claude Console. That produces a personal key, the type of Developer API key that fits a tool only you run. It acts as you, with your roles, and it works either in a single workspace or in the workspaces where your role allows API use. Which of those applies depends on whether the key is scoped to one workspace or to the organization. Keep in mind that a personal key stops working when you leave the organization or are removed from it, so a shared or unattended workload should get a service account key.